**What caching layout holds up best for a coding agent on the Claude API whose message history gets unpredictable?**

Use two breakpoints. Place an explicit marker on the last block of the static system prefix, and add top-level automatic caching for the growing conversation, where the model and platform support it:

```json
"system": [
  {"type": "text", "text": "<static agent instructions>",
   "cache_control": {"type": "ephemeral"}}
],
"cache_control": {"type": "ephemeral"}
```

The explicit marker gives the expensive shared part a guaranteed read point that survives whatever happens later in `messages`. The top-level field follows the tail forward turn by turn with no marker bookkeeping. Both default to a 5-minute TTL. If you need the 1-hour TTL for the tail, set `ttl: "1h"` on the system marker too, because longer TTLs must come first.